To start Claude Code sessions with the organization's centrally managed `CLAUDE.md` and Claude's auto memory notes and nothing else, you need to keep several things out at launch: user, project, and local `CLAUDE.md` files, `.claude/rules/` files, and all `AGENTS.md` files. Setting **Project instructions** to `managed-only`, available from v2.1.277, does that. Some repository instructions can still enter the session afterward, because path-scoped rules and a subdirectory's own `CLAUDE.md` and `.claude/rules/` files continue to load on demand.